**Running a cloud task on only some pull requests**

To keep a Claude Code cloud scheduled task from running on every PR, you can select by who wrote it (Author, a GitHub username), by its text (Title, or Body for the description), by branch (Base branch for the target, Head branch for the origin), by Labels, or by state (Is draft, Is merged). One unmet condition is enough to stop the run, since all of them must hold together. These options are the pull request filters of the GitHub trigger, part of a research preview feature earlier known as routines.